# Timeline: from installing a Claude Code plugin to using it

This sequence follows the account of auto-discovery given by the plugin-structure skill in Anthropic's plugin-dev plugin. Auto-discovery is how Claude Code finds and loads a plugin's components by itself.

**At installation.** The plugin's components register with Claude Code.

**At enablement.** The components become available for use. Claude Code reads the manifest at `.claude-plugin/plugin.json` when the plugin is enabled. MCP servers start automatically at this point and integrate with Claude Code's tool system. They are defined in JSON, either in `.mcp.json` at the plugin root or inline in `plugin.json`.

**What discovery covers.** Besides reading the manifest, Claude Code does the following:

- It scans `commands/` for `.md` files.
- It scans `agents/` for `.md` files.
- It scans `skills/` for subdirectories that contain a `SKILL.md` file.
- It loads hooks from `hooks/hooks.json` or from the manifest.
- It loads MCP servers from `.mcp.json` or from the manifest.

Any custom paths named in `plugin.json` are added to the default directories and do not replace them.

**While Claude Code runs.** Hooks, the plugin's event handlers, execute as events occur. The available events in the skill's list are SessionStart, SessionEnd, UserPromptSubmit, PreToolUse, PostToolUse, Stop, SubagentStop, PreCompact and Notification.

**After a change.** No restart is required. Changes take effect on the next Claude Code session.